Pacific Community Ventures (PCV) lends to entrepreneurs who often apply with sparse financials, no credit score and no banking history. A conventional risk model is built to screen out exactly that profile, according to PCV's Claude case study. Underwriters, the staff who decide on loan applications, have always made such calls through hours of conversation. PCV's question was whether AI could speed that up without importing the biases that community lenders exist to correct.